**Clear-win levers**

In the Claude Cookbook's latency optimization guide for the Claude API (November 2, 2026), "clear wins" are levers that help latency and cost without any tradeoff. Four entries made that list for the guide's example agent: prompt caching; streaming together with UI shown during thinking; a turn cap, last-call message and timeout; and structured answers, where responses go through an answer tool with fixed fields. On that agent's eval, prompt caching cut cost by 85% and had no impact on latency or accuracy. All four stayed on in the baseline for the final test.